`model`, `max_tokens` and `messages` are the fields that a basic Claude Messages API request sets. `model` holds a model ID, `max_tokens` caps the length of the response in tokens, and `messages` lists the turns, each with a `role` and `content`. In a request, `content` can be a string, as in this Python SDK call to Claude Opus 5.6, or an array of blocks.

```python
import anthropic

message = anthropic.Anthropic().messages.create(
    model="claude-opus-5-6",
    max_tokens=1024,
    messages=[{"role": "user", "content": "Hello, Claude"}],
)
print(message)
```